Before approving Claude Code on Amazon Bedrock for sixty engineers, Elin, who runs the platform team, asks how much traffic their sign-in service will see. She fears one IAM Identity Center call per model request and has started sketching a caching script.

Claude Code already caches. It resolves the AWS default credential provider chain once and holds the resulting credentials in memory. They are reused until five minutes before their expiry, or for one hour if they carry no expiration. For a profile backed by SSO, that works out to about one credential request to IAM Identity Center per credential lifetime.

The cache is cleared when the API returns a credential error, and the retry resolves fresh credentials. It doesn't apply to Amazon Bedrock API keys, and setting `CLAUDE_CODE_SKIP_AWS_CRED_CACHE=1` switches to resolving the chain on every request.